Reaching Claude Platform on AWS from the Anthropic SDK takes a client whose identifier changes with the language. Rust code uses `aws::Client`, PHP uses `Anthropic\Aws\Client`, and Ruby uses `Anthropic::AWSClient`. In C# the name is `AnthropicAwsClient`, in Java `AwsBackend`, and in TypeScript `AnthropicAws`, while a Go program calls `anthropicaws.NewClient()`. All of these are forms of one client that is still in beta, `AnthropicAWS`.